Suppose your Claude Code settings file asks for a one-hour prompt cache on the main conversation, and the session isn't following it. Check the per-session overrides. `FORCE_PROMPT_CACHING_5M` wins over every other control, and `CLAUDE_CODE_PROMPT_CACHE_TTL` comes next. Only after those two does Claude Code use the settings key `promptCacheTtl`, available from v2.1.242. `ENABLE_PROMPT_CACHING_1H` sits last in the order, so it cannot override a lifetime chosen through the key.